**Which entry in the Claude Code Base Action's execution log should I treat as the final answer?**

Follow the approach of the PR review script in the action's README, which parses the JSON log at the `execution_file` output into `executionLog`. It walks the log from the end and prefers the last event whose `type` is `'result'` and whose `result` field is a string:

```js
for (let i = executionLog.length - 1; i >= 0; i--) {
  const entry = executionLog[i];
  if (entry?.type === 'result' && typeof entry.result === 'string') {
    review = entry.result;
    break;
  }
}
```

If no result event was written, the script scans backwards again for `assistant` events. It keeps the `text` blocks in `message.content`, joins them with newlines, and stops at the last assistant event that yields any text.